Starting in the Bedrock console, a developer could get Claude Opus 4.7 or Claude Haiku 4.5 on a self-serve basis as of April 16, 2026. Calls went to the Messages API path `/anthropic/v1/messages`, using global or regional endpoints across 27 AWS regions. No subset of customers was singled out, since Anthropic opened the offering that day to all Amazon Bedrock customers. Its name is Claude in Amazon Bedrock.